**Does refresh token handling in MCP really need written guidance? What goes wrong without it?**

Two kinds of things go wrong, according to Model Context Protocol proposal SEP-2207, created on 2026-02-04. It warned that implementations left without guidance may behave inconsistently, and called this an interoperability gap. The first possible result is a poor user experience, where people are asked to re-authenticate frequently. The second is a security issue: refresh tokens get issued to clients that have no secure way to store them. The proposal addresses this by setting expectations around the `refresh_token` grant type and the `offline_access` scope. It is preserved as a historical record, so consult the current MCP specification for what is required now.